**Q: My PI won't trust a number unless she can see how it was computed. If Claude Science gives me a result, is it a black box? And can she get involved?**

You can trace it. Claude Science (in beta, on Pro, Max, Ultra, Team and Enterprise plans) offers two ways to check how a result was made. You can view the code that produced it, or you can download the analysis as a Jupyter notebook and explore it in your own tools.

For involving your PI or the rest of the group, Claude Science lets you share an analysis, and it lets you write up results together.